The Claude Code ROI guide by Kashyap Coimbatore Murali ends with four key steps. The first is to enable telemetry immediately, since even console output gives basic insights. The second is to set up Prometheus for real measurement, with dashboards and queries. The third is to track both cost and productivity metrics, because both sides of the ROI equation are needed. The fourth is to use automated reporting for regular reviews, letting Claude generate the insights from the data.